"EU nexus" is a required field (`eu_nexus`) in the ai-inventory skill of Anthropic's ai-governance-legal plugin, found in the claude-for-legal repository. The skill puts it as a three-part question: is the AI system deployed in the EU/EEA, offered to users in the EU/EEA, or used to produce outputs that affect people in the EU/EEA? According to the skill, EU AI Act analysis applies if any one of the three is true.